To learn about a public company's executive compensation and board composition, the filing to pull is the DEF 14A proxy, while material events, acquisitions and management changes come from 8-Ks. Quarterly updates are in recent 10-Qs, and the latest 10-K holds the business description, risk factors, financials and MD&A, meaning management's discussion and analysis. This mapping of SEC filings to their contents appears in the Task 1 (Company Research) guide of the initiating-coverage skill, part of Anthropic's GitHub repository anthropics/financial-services.